Searching the agent's messages for phrases like "moving on to" is how a Java app for film-festival programmers guesses which stage a job has reached. Any change of wording breaks the tracker.

Explicit events exist for this in Claude Managed Agents (beta, header `managed-agents-2026-04-01`) when the agent has dynamic workflows turned on. The session's stream carries `workflow_run.phase_started` when a workflow run enters one of its phases and `workflow_run.phase_ended` when it leaves one.

Both include `workflow_run_id` and `workflow_run_phase_id`; the ended event also has `phase_started_id`. In Java those are `workflowRunId`, `workflowRunPhaseId` and `phaseStartedId`. PHP writes the phase field as `workflowRunPhaseID`, while C# and Go use `WorkflowRunPhaseID`. The tracker highlights a phase on the started event and clears the highlight on the ended event with the same run and phase IDs.